`docker volume prune --all` must never be run on the Docker host of a self-hosted Claude Managed Agents deployment on Docker Compose. Each session stores its `/workspace` files in a volume, and its sandbox stops when the session is idle. The command deletes the files of live sessions that are between turns.